`implementation("com.anthropic:anthropic-java:3.27.0")` is the Gradle line that declares the Anthropic Java SDK at the version used in the Claude Managed Agents (beta) quickstart. Its colon-separated parts are the group `com.anthropic`, the artifact `anthropic-java` and the version `3.27.0`. A Maven build states the same three values as separate elements:

```xml
<dependency>
    <groupId>com.anthropic</groupId>
    <artifactId>anthropic-java</artifactId>
    <version>3.27.0</version>
</dependency>
```